**Path forms that a worktree-isolated Claude Code session refuses to write through**

An unreadable ancestor directory, a network-share or device-namespace shape, or a symlink that stores a raw dot segment can each keep Claude Code from pinning a path to a single location. In a session or subagent isolated in a worktree, the write is then stopped. Claude gets the explanation as a tool error and tries the direct symlink-free path, so action is rarely needed. The worktree-isolation guard reports it as `This write was blocked because the path is spelled in a form that cannot be safely resolved`.